An identity administrator at a nonprofit is registering Claude Desktop on 3P with the organization's identity provider (IdP) so that staff can reach Vertex AI through Workforce Identity, using their work login instead of a Google identity. The registration form asks where to send people after sign-in, and he doesn't know what to enter.

The answer depends on `inferenceVertexWorkforceAuthFlow` ("Workforce Identity sign-in flow"), an enum key available since version 1.25927.0 that chooses how the IdP sign-in runs. It accepts two values. `browser`, the default, uses the system browser. `broker` uses the operating system's Microsoft Entra broker, needs Microsoft Entra ID and does not work on Linux.

With `browser`, he registers the redirect URI `http://127.0.0.1:<port>/callback` at the IdP. For Entra, the URI to register has no port: `http://127.0.0.1/callback`.